Tidying a shared HTTP wrapper, the maintainer of a ferry-booking backend finds an `anthropic-beta` header with a dated value, `mcp-client-2026-11-21`, on the calls that let Claude read internal sailing schedules. It looks like leftover clutter, and she considers deleting it.

The header should stay. Beta headers on the Claude API give access to experimental features and new model capabilities before they become part of the standard API. Her calls rely on MCP tunnels on Claude Platform, which connect a workspace to private Model Context Protocol (MCP) servers and are in research preview on every model. On the Messages API, tunnels require `mcp-client-2026-11-21`, `mcp-client-2026-09-15` or `mcp-client-2025-11-20`. In the Python SDK the value goes in the `betas` list of `client.beta.messages.create`, for example `betas=["mcp-client-2026-11-21"]`. The body and header follow the standard MCP connector format; only the server `url` is specific to the tunnel.